**Q: Procurement asked me which legal documents apply when we use Claude with Enterprise Frontier Safeguards. What should I point them to?**

Point them to your organization's agreement with Anthropic, because Enterprise Frontier Safeguards (EFS) is made available under it. Examples of those terms are the Internal use only terms, the [Commercial Terms of Service](https://www.anthropic.com/legal/commercial-terms), and the [Service Specific Terms](https://www.anthropic.com/legal/service-specific-terms).

Tell them as well that EFS is in beta. If you get access through the Claude Console, there is also an acceptance step: once Anthropic confirms that your organization is eligible, an Organization Admin accepts the terms from the Programs page.